A founder of a small kitchenware brand finds a near-copy of her bestselling product on a marketplace, with similar packaging and a similar name. She asks her in-house lawyer whether it is worth chasing, and the lawyer needs an organized first look before deciding.

The infringement-triage skill, part of the ip-legal plugin (the IP Counsel Plugin) in Anthropic's claude-for-legal GitHub repository, is built for that moment. It triages infringement across trademark, copyright, patent and trade secret. What comes back is a flag list showing the factors that cut each way, not a finding that anyone infringes.

The same skill also covers the reverse case, where your company might be infringing someone else's rights, and the question of whether a matter is worth pursuing and how. The lawyer reviews the flags and makes the decision.